**"Retrying refused batch requests": how the example handles refusals**

"Retrying refused batch requests" names the Claude Platform example for dealing with refusals in batch processing, where many requests are submitted together and their results are read afterward. The method starts from the results of a batch. The developer looks through them to find the requests that were refused, then submits those requests in a second batch addressed to another model. The example presents a sample and the result it produces.